A platform engineer at an asset manager is reviewing an AI workflow that makes many data calls in a row. She worries that figures fetched early in a long session could be lost by the time the report is written.

The `earnings-preview-single` skill, part of the S&P Global plugin in Anthropic's `anthropics/financial-services` repository, addresses this with its Intermediate File Rule. At the start of Phase 1, the setup phase, Claude is told to create a working directory:

```
mkdir -p /tmp/earnings-preview
```

From then on, all raw data from each MCP tool call must be written to files in `/tmp/earnings-preview/` immediately after the call returns, before the next call is made. The skill's stated reason is that this protects the data from context window compression, and it says not to hold data only in memory. The first such file is `/tmp/earnings-preview/company-info.txt`.